Hikers say that the route descriptions in a trail-guide app have turned stiff and jerky since it moved to Claude Fable 5.2. The system prompt still carries an old rule: "one instruction per sentence, in 20 words or fewer."

Claude Fable 5.2 follows style rules for writing closely, so a hard limit like that one can make its prose choppy. The order of the fix matters. First, remove the style rules that are no longer needed. Then, where the model writes final reports or handoffs, such as the app's end-of-run note to its editors, add Anthropic's "Communicating clearly" system prompt text. It favors short sentences without setting a word cap, and it includes this line:

```text
Use a paragraph of flowing prose where ideas connect, and keep bullets for lists of separate items.
```

Edit the system prompt for new conversations only.